The Crossbeam Skills plugin for Claude takes three kinds of information from Crossbeam and brings them into revenue workflows: partner overlap, co-sell context and ecosystem signals. Its Claude marketplace listing names five workflows that receive this information. They are co-sell plays (selling into an account together with a partner), ecosystem-qualified prospecting, account briefs, pipeline prioritization and partner outreach.